**Where do `model` and `system` go in a Claude Managed Agents session request? I see no top-level field for them on `sessions.create()`.**

They belong on the agent. Claude Managed Agents splits the work between two objects: an agent, which is a persisted configuration, and a session, which is a run that references it. `model`, `system`, `tools`, `mcp_servers` and `skills` are top-level fields on `POST /v1/agents`. A session requires the ID of an agent that already exists, so the order has no exceptions:

```
1. POST /v1/agents     model, system, tools, mcp_servers, skills
2. POST /v1/sessions   agent: "agent_abc123"
```

If you have no agent yet, creating one is step zero. The string form of `agent` uses the agent's latest version.